**Measuring input size when tool search is in the request**

A one-token request is the way to measure input size on the Claude API when the tool list contains a server tool like tool search. Limiting generation with `max_tokens=1` keeps the output minimal, and the response's `usage.input_tokens` reports the input that was billed. This detour exists because the usual measuring method, `client.messages.count_tokens`, does not accept server tools. The Python snippet uses your own `client`, `MODEL` string and `TOOLS` list:

```python
tool_search = {"type": "tool_search_tool_regex_20251119", "name": "tool_search_tool_regex"}
r = client.messages.create(
    model=MODEL,
    max_tokens=1,
    tools=[tool_search] + TOOLS,
    messages=[{"role": "user", "content": "Review claim CLM-003."}],
)
print(r.usage.input_tokens)
```